**Q: We already have an MCP tunnel running for our staff in claude.ai on Claude Enterprise. I figure my Messages API app can just reuse that tunnel to hit the same private server. Right?**

No, each product needs its own tunnel. An MCP tunnel gives Claude a path to a Model Context Protocol (MCP) server inside your private network. To use one server in both Claude Enterprise and Claude Platform, you get access and set up a tunnel for each of them.

Your Messages API app falls under Claude Platform, where MCP tunnels are in research preview. Request access to that preview, then set up a Claude Platform tunnel to the same server. The Claude Enterprise tunnel is the one for your members working in claude.ai.